**Q: Is there anything on the Claude marketplace for signing or redacting documents? I'd like to do it from Claude Desktop.**

Yes, Nutrient DWS covers both. It is a plugin listed on the Claude marketplace, and its listing describes it this way: "Process, sign, redact, and transform documents from Claude Desktop using Nutrient." Signing and redaction are therefore two of four jobs it names, alongside general processing and transforming documents. The work is done with Nutrient, and Claude Desktop is where you use it, since the plugin is packaged as a local Claude Desktop extension. Among its tools are document_signer and ai_redactor, whose names match the two tasks you asked about.